Order of precedence is the rule that Claude Tag applies when one request matches more than one domain entry (a host allow or block rule) or credential. Level comes first: Bundles attached to the channel rank ahead of Bundles attached to its workspace. Action comes second: among matches at the same level, a block entry wins. The entries themselves are managed with the Claude Tag API, in beta and available to Claude Enterprise organizations only.